Before installing anything for his team, Tobiah, who maintains the developer tools at a game studio, likes to know what an add-on actually contains. A colleague suggested a plugin that chooses a Claude model and effort level for each task and helper agent, and Tobiah wants to see its parts first.

The plugin is ModelMancer, and its page in the Claude marketplace answers him under the heading "What's included." Only one component is listed there: a file named `register.ts`, labeled as a hook. No other components appear in that list. So when Tobiah writes up his note for the team, he records ModelMancer's listed contents as a single hook, `register.ts`, alongside the listing's own description of a plugin that picks the model and effort for the best quality at the lowest cost and learns from the user's outcomes.